Service accounts on the Claude Platform give each workload an identity, a set of roles and an audit trail of its own, instead of a shared API key. Anthropic introduced them on June 17, 2026, together with the general availability of Workload Identity Federation (WIF). In WIF, a federation rule binds an external identity to a service account, whose roles then bound the access token that is issued.